**The upload event is still in the Activity Feed. Does that mean I can recover the file?**

*Someone on my team said the Compliance API keeps files for six years.*

The six years apply to activity records, not to file content. Once a file is deleted, its content is gone, and requests for it return 404 `not_found_error`. What stays are the file's activity records, such as `claude_file_uploaded` or `claude_file_deleted`, which remain in the Activity Feed for the 6-year retention window.

Seeing a `claude_file_uploaded` entry in `GET /v1/compliance/activities` tells you that the upload took place. It does not tell you that the content can still be retrieved.